**Q: I keep asking Claude Cowork to "write something up," and then I have to redo it because the result is the wrong shape or way too long. What am I leaving out?**

Your prompt doesn't name the deliverable. In a Claude Cowork prompt, the deliverable is the finished piece of work you want, and naming it means being specific about format and length. Replace "write something up" with wording such as:

- "A one-page brief"
- "A slide for the QBR" (quarterly business review)
- "A ranked list with notes per candidate"

Each phrase tells Claude what the result should look like before it begins, and those specifics save you from regenerating the output. A good prompt also names the inputs and any nuances Claude needs.